Samira has copied her company's Claude Code settings into the Enterprise Admin Console and turned on sign-in for a pilot group. She plans to clean up their laptops on Friday and email instructions on Monday.

The cleanup is needed for the console's settings to take effect. From the pilot developers' computers she removes whatever delivers Claude Code's managed settings: the `managed-settings.json` file and any drop-in files, the MDM profile, or the registry policy. The Claude Desktop configuration profile stays in place.

Her timing should change, though. Until a developer signs in, neither the old file nor the console settings apply on that computer, so the sign-in instructions should go out straight away, on the same day. After checking that the settings apply, she repeats the removal for everyone else.